**`maxEvents` in MCP `events/poll`**

`maxEvents` is an optional cap on how many events one `events/poll` call returns, defined by the MCP Events extension in SEP-3415 (Final, created 2026-10-05). If more events are available than the cap allows, the server returns a partial batch with an intermediate cursor (the position reached so far) and sets `hasMore: true`. If the client omits the field, the server uses its own default.

```json
{
  "name": "email.received",
  "arguments": {"from": "*@anthropic.com", "redact_pii": true},
  "cursor": "historyId_99842",
  "maxEvents": 50
}
```